**`ap2_mandates.py` in `mongodb_on_cma`**

`ap2_mandates.py` implements mandate signing and verification for AP2, the Agent Payments Protocol, using ES256 JWTs. The module is part of the `mongodb_on_cma` package in Anthropic's claude-cookbooks repository, which supports the cookbook "Fraud Review Agent with MongoDB Atlas and Claude Managed Agents". The package's README describes it as "a crypto black box": the notebook calls it through `verify_mandates` and then acts on the verdict that comes back.